A podcast network's agent assembles show notes every night and hands the transcript cleanup to a helper agent. Someone archived the helper, thinking it was unused. The next night no notes appeared, and the job has stayed silent since.

The nightly job is a scheduled deployment in Claude Managed Agents (beta), and the helper is a subagent that the main agent references. When a deployment's agent references an archived subagent, the next trigger records a failed deployment run with `error.type: "agent_archived_error"` and pauses the deployment, which explains the continued silence.

Recovery has three parts. The developer updates the agent to remove or replace the archived subagent, updates the deployment with the same agent ID in `agent` so that it moves to the latest agent version, and then unpauses it with the Python SDK:

```python
client.beta.deployments.unpause(deployment.id)
```